**Can't reboot this Mac today. Is the memory setup stuck until I do?**

I believed that the `/mnt` link only shows up after a restart. The `mnt` entry is in `/etc/synthetic.conf`, and my self-hosted Claude Managed Agents worker needs `/mnt/memory` for memory stores.

**Answer:** A restart isn't needed. `apfs.util` with the `-t` option creates the link from the line you added:

```bash
sudo /System/Library/Filesystems/apfs.fs/Contents/Resources/apfs.util -t
ls -ld /mnt /mnt/memory
```

The second command confirms the result. Its first line should end with `/mnt -> System/Volumes/Data/mnt`, and its second line should show the worker's user as the owner of `/mnt/memory`. Once both match, start the worker. Anthropic tested this setup on macOS 26.7.1 with the `ant` CLI worker, and the feature is in beta on the Claude API.